**Model deprecations as the support check for Claude Opus 5.5**

Model deprecations is a page of the Claude Platform docs, located at https://platform.claude.com/docs/en/about-claude/model-deprecations. It tells a developer whether a Claude model is still supported and which retirement commitment covers it. Claude Opus 5.5 (`claude-opus-5-5`) is a typical case for a lookup: it was released on September 22, 2026, carries the status Active (legacy), and is set to retire not sooner than September 22, 2027. Claude Opus 5.6 is the current Opus model, and Anthropic suggests considering a migration to it.